Devon has just become organization owner for a county parks department. A colleague mentioned that Claude was already linked to some internal systems, and Devon wants to check which ones before hooking up the reservations database. He cannot tell which admin screen to open.

These links are called connectors in Claude for Government. Each one ties Claude to an external service that runs a Model Context Protocol (MCP) server, which publishes tools that Claude can call. Tenant administrators and organization owners see and add them in one place:

1. Go to **Settings > Config**.
2. Under **Integrations**, open the **Connectors** card to see the connectors.
3. Click **Add connector** to create a new one.

Devon reviews the card first. Then he clicks **Add connector** and enters the name, server address, transport and authentication for the reservations server.